**Q: I'm naming a new environment variable for the Anthropic C# SDK. My assumption is that I should copy what the other SDKs do instead of inventing my own name. Correct?**

Correct. The CLAUDE.md guide in `anthropics/anthropic-sdk-csharp` makes matching the other SDKs the default for anything cross-SDK. Environment variable and option names are on its list, along with several other areas:

- Header semantics should match.
- Credential precedence should match.
- Client-side policies should match, such as the non-streaming `max_tokens`/timeout guard.
- Helper shapes should match, such as aggregation returning the non-streaming `Message` type.

When your change touches one of these areas, check how the other SDKs handle it and start from that behavior.